**Self-hosted worker uploads artifacts to Anthropic, right?**

*Our Managed Agents environment uses `config: {type: "self_hosted"}`. I assumed the worker would push deliverables to the Files API when a turn ends.*

That assumption comes from cloud environments and does not carry over. With Claude Managed Agents, a self-hosted sandbox runs tool execution in a container you control. It has no `/mnt/session/outputs/` directory, and its worker does not upload deliverables.

Handle outputs on your side. Pick a directory under the sandbox's working directory, and write its full path into the agent's system prompt as the place for finished files. Then gather those files from your own infrastructure. If you reuse a prompt written for a cloud environment, replace any mention of `/mnt/session/outputs/` with your directory's full path.